**Keeping a tools-only Ruby MCP server from advertising more**

Left to its defaults, the Ruby gem for the Model Context Protocol (MCP) announces prompts, resources and logging to clients in addition to tools, even when a server implements nothing but tools. To make the announcement match what the server really provides, name only tools when constructing it. The setting for this is the `capabilities` keyword of `MCP::Server.new`, and for a server like the tutorial's weather example its value is:

```ruby
capabilities: { tools: {} }
```